At an investment newsletter, an engineer has a Node script that loads a long annual report and sends it to Claude repeatedly while editors prepare a piece. He needs a working call that avoids full price for the report on each repeat.

The Claude API's automatic prompt caching covers this, because it lowers the cost of the cached portion on requests after the first. With the TypeScript SDK the call looks like this:

```typescript
import Anthropic from "@anthropic-ai/sdk";

const client = new Anthropic();

const response = await client.messages.create({
  model: "claude-opus-5-6",
  max_tokens: 16000,
  cache_control: { type: "ephemeral" },
  system: largeDocumentText,
  messages: [{ role: "user", content: "Summarize the key points" }],
});
```

Here `largeDocumentText` holds the report and goes in `system`, while the short instruction is the user message. `cache_control` is a top-level parameter, and it tells the API to cache the last cacheable block.